Before writing a line that is new or has changed, Claude Code in screen reader mode can keep the terminal cursor at the beginning of the current line for a chosen number of milliseconds. On Claude Code v2.1.233 or later, a user specifies the duration of that hold by setting the `CLAUDE_AX_PREPARK_MS` environment variable.